**`Workflow` in `allowedTools`**

`Workflow` is the Claude Agent SDK tool for dynamic workflows, in which a script executed outside the conversation context orchestrates many agents. It is available in the TypeScript Agent SDK v0.3.149 and later. Listing `Workflow` in the `allowedTools` option of a `query()` call auto-approves workflow runs for that query.

```typescript
import { query } from "@anthropic-ai/claude-agent-sdk";

for await (const message of query({
  prompt: "Audit every service in this repo for unhandled promise rejections",
  options: {
    allowedTools: ["Read", "Grep", "Glob", "Workflow"]
  }
})) {
  if ("result" in message) console.log(message.result);
}
```